**I left `max_iterations` off my `user.define_outcome` event, expecting the agent to loop indefinitely until it passes. Will it?**

No. The field is optional, but omitting it gives you the default of 3, not an unlimited loop. In Claude Managed Agents (beta, header `managed-agents-2026-04-01`), an agent working on an outcome iterates until it succeeds against the rubric or runs out of iterations. To allow more rounds, set the value explicitly, up to the maximum of 20:

```json
{
  "type": "user.define_outcome",
  "description": "Build a DCF model for Costco in .xlsx",
  "rubric": { "type": "file", "file_id": "file_01..." },
  "max_iterations": 20
}
```